**Saying where the numbers should come from**

An equity analyst has more than one financial data integration available in Claude. Her prompts ask for "Microsoft's revenue and margins" and leave the origin of the figures unstated, although she specifically wants fundamentals from SEC filings.

Financial analysis prompts to Claude should name the specific data source, such as Daloopa or Kensho/S&P Global. The integrations provide different types of data: Daloopa focuses on SEC filings and fundamentals, while Kensho offers S&P Global market data and business relationships. For her purpose, she writes:

```
Using Daloopa, retrieve Microsoft's (MSFT) revenue, operating margin, and free cash flow for Q1 2023 through Q4 2024, then calculate year-over-year growth rates
```

For market data or business relationships, she would name Kensho instead.